Swapping the working model changed how often a second model got asked for advice, from most tasks to almost none. With Claude Fable 5.1 available for consultation on Claude Managed Agents, Claude Opus 5 at low effort called on it for 88% of tasks in each run, while Claude Opus 5.5 at `low` did so for a single task out of 300. Anthropic observed this spread in advisor consult rate on Chartography, Surge AI's 100-question chart-reading benchmark.